# Code reading: status dispatch and cleanup in the Zoom plugin's Canvas API example

The Windows Video SDK guide in the Zoom plugin for Claude recommends the Canvas API for screen share subscription. With it, the SDK draws the shared screen straight into a window handle (`HWND`) that the app supplies. The guide reserves the Raw Data Pipe, labelled advanced, for apps that process the frames themselves for recording, effects or computer vision. The excerpt below is the `switch` at the centre of the Canvas API example, where `pShareAction` is the `IZoomVideoSDKShareAction*` for the share and `status` is its share status.

```cpp
switch (status) {
    case ZoomVideoSDKShareStatus_Start:
    case ZoomVideoSDKShareStatus_Resume:
        SubscribeToShare(pShareAction, userName);
        break;

    case ZoomVideoSDKShareStatus_Pause:
        // The subscription remains active
        break;

    case ZoomVideoSDKShareStatus_Stop:
        UnsubscribeFromShare(pShareAction, userName);
        break;
}
```

`SubscribeToShare` and `UnsubscribeFromShare` are private helpers in the example's own delegate class. Start and Resume share one branch, and both lead to subscribing. Pause calls neither helper: the subscription stays in place, and showing a "Paused" overlay is left as an option. Only Stop triggers an unsubscribe.

The cleanup helper has three parts. It looks the share action up in `activeShares_`, the example's map of active shares, and returns if there is no entry. It then fetches the canvas and detaches the window, guarded by a null check:

```cpp
IZoomVideoSDKCanvas* shareCanvas = pShareAction->getShareCanvas();
if (shareCanvas) {
    shareCanvas->unSubscribeWithView(shareWindow_);
}

activeShares_.erase(it);
```

Here `shareWindow_` is the window handle and `it` is the iterator returned by the lookup. The last line removes the share action from the map.